**Worked Example: Following a Failed Pipeline with Astronomer Data Agents**

Suppose a data engineer finds that an Apache Airflow pipeline named etl_pipeline failed overnight. The engineer has Astronomer Data Agents, a Claude plugin for Airflow and Astronomer, and works through the problem using prompts suggested in the plugin's listing. In Airflow, such a pipeline is called a DAG (directed acyclic graph).

The first request is "Debug why my etl_pipeline DAG failed last night". It matches a key capability that the listing describes as deep failure diagnosis with root cause analysis. To see the evidence firsthand, the engineer turns to `af`, the plugin's CLI tool for terminal-based Airflow interaction, which can inspect task logs and check environment health without leaving the coding session.

Next the engineer wants to know what feeds one of the warehouse tables and asks: "Trace where the orders_fact table gets its data from". This is a question about data lineage, the path that data takes between tables. The plugin traces lineage both upstream and downstream, and the tracing includes column-level lineage.

To examine another table, the engineer asks: "Profile the customers table and check data quality". According to the listing, the plugin's table profiling comes with data quality scoring.

If a DAG has to be written as part of the fix, the plugin has a structured DAG authoring workflow with validation checkpoints. From the terminal, `af` can then list DAGs and trigger a run.